**Commit ids and tags as the ultrareview base**

The base argument of `/code-review ultra` isn't limited to branch names. Ultrareview, Claude Code's research preview cloud code review, also takes a commit id or a tag there. The review then covers the changes on your branch since that commit. The commit id or tag goes in the same position that `develop` occupies in this branch example:

```text
/code-review ultra develop
```